**We have three tiny sales Agent Skills and it looks messy. Can I merge them this week?**

Merge them only when evaluations support it. Your starting point is the recommended one: teams should begin with narrow, workflow-specific Agent Skills rather than broad, multipurpose ones, and consolidate as patterns emerge across the organization. The condition for merging is that the consolidated Skill's evaluations confirm performance equivalent to the individual Skills that it replaces. A typical progression looks like this:

- Start: `formatting-sales-reports`, `querying-pipeline-data`, `updating-crm-records`
- Consolidate: `sales-operations`

Build the combined Skill, evaluate it, and compare its results with those of the three originals. If it falls short, keep the narrow Skills in place.